**Self-check exercises: Compliance API session transcripts**

These exercises assume a Claude Enterprise organization. Answers follow each one.

**1. Sort these into local or not local: Claude Code in an IDE extension, the Outlook add-in, Claude Tag in Slack, a Claude in Chrome scheduled shortcut.**
All but Claude Tag are local, meaning they run on the user's machine under a Claude Enterprise sign-in. The local set also covers Claude Code in the terminal or Claude Desktop, Cowork in Claude Desktop, the Claude Science desktop app, Claude for Microsoft 365 in Excel, PowerPoint, and Word, the Google Docs, Sheets, and Slides add-ins, and Chrome's classic side panel. Cowork, Claude Code, and Microsoft 365 coverage is stable; the others are in beta.

**2. A tool result has a 40,000-byte text entry. How much does a default transcript hold?**
It holds 10,000 bytes. That cap applies to each result text entry and each tool input, in local and remote transcripts alike, and can rise to about 1 MiB on request. Prompts and responses are included as well. OpenTelemetry logging for Cowork and Claude Code gives prompts and responses subject to content-capture settings, truncated summaries of inputs, and result metadata such as size and success; an optional, size-capped setting lets Claude Code capture result content.

**3. A tool call reads an image file. What appears?**
File contents arrive only through tool calls and only as text. A local transcript shows a placeholder, and a remote one omits the content. OpenTelemetry records the file path, and Claude Code has an optional, size-capped setting for contents.

**4. The customer-managed encryption key protecting local transcripts is revoked. Which calls fail?**
The messages endpoint returns 503 Service Unavailable for affected pages, as it does for a disabled or unreachable key, and never labels them `not_captured`. Listing and metadata retrieval keep working.